# Code review: three Claude Code hook scripts

A teammate submitted three command hooks for Claude Code, which are shell commands that receive event JSON on stdin and can return a JSON decision. These are the review comments.

**1. `PreToolUse` guard: approved.** The script blocks database writes before the tool runs, and its output has the right shape. The verdict and the reason sit directly under `hookSpecificOutput`:

```json
{"hookSpecificOutput": {"hookEventName": "PreToolUse", "permissionDecision": "deny", "permissionDecisionReason": "Database writes are not allowed"}}
```

**2. `PermissionRequest` auto-approver: change requested.** The draft borrowed the flat layout of the first script. `PermissionRequest` expects `behavior` and `updatedInput` inside a `decision` object. To allow the request and rewrite the command, return this:

```json
{"hookSpecificOutput": {"hookEventName": "PermissionRequest", "decision": {"behavior": "allow", "updatedInput": {"command": "npm run lint"}}}}
```

**3. `SessionStart` titler: two changes requested.** The draft always emitted `sessionTitle`, and it read `model` without a check.

First, the unconditional title can overwrite a name someone chose. The input field `session_title` is present when a custom title is set, for example through `--name`, `/rename`, a hook's `sessionTitle` output, or the Agent SDK's `renameSession()`. Look at it before emitting a title. Generated titles don't count as custom and never show up in that field, so an unnamed session still gets the hook's title.

Second, `model` holds the active model identifier but isn't guaranteed. Claude Code can omit it, for instance after `/clear` or when conversation recovery restores a session. A Python revision covers both points:

```python
import json, sys

data = json.load(sys.stdin)
output = {"hookEventName": "SessionStart"}
if "session_title" not in data:
    output["sessionTitle"] = "auth-refactor"
if "model" in data:
    output["additionalContext"] = f"The active model is {data['model']}."
print(json.dumps({"hookSpecificOutput": output}))
```